Kenji has just joined an agency and added the Adspirer Search Ads plugin to Claude. He needs to link a client's ad accounts and see what is live. A week later he cannot remember which accounts he linked or how much of his allowance remains.

Two commands in the plugin handle these moments. On the first day he runs:

```
/setup
```

This connects Google Ads and Microsoft Advertising to Adspirer, lets him choose the accounts to work on, and gives a first look at what is running. For the later question he runs:

```
/status
```

It shows which Google Ads and Microsoft Advertising accounts are connected and active on Adspirer Search Ads, along with how much of his plan's usage is left.